Fabio Rapposelli, Chief Technology Officer of Satispay, summarized the company's mid-2025 evaluation of AI coding tools in Anthropic's case study. He said that "Claude Code's output, both the code it wrote and the reviews it produced, was considered best across the board." On reviews specifically, he added: "Claude's reviews caught real issues, with real explanations, at a quality our engineers recognized as genuinely useful."